**Which kind of Claude API tool should wrap our in-house warranty eligibility logic, and who ends up running it?**

A user-defined client tool, and you run it. This type is the choice for custom business logic, internal APIs and proprietary data. You write the schema, and your application handles both execution and the agentic loop, the cycle of requests that carries each tool call. Send your `tools` array with the user message. While `stop_reason` is `"tool_use"`, run the tools named in the `tool_use` blocks, then send a new request with the original messages, the assistant's response and a user message holding the `tool_result` blocks. Any other stop reason, such as `"end_turn"`, ends the loop.